**Q: Our organization just got the Safety Cases API. My long-standing Console Admin API key gets a 403 on it. I figured existing keys would pick up access automatically?**

They don't. When you request Safety Cases, a Console Admin API key (`sk-ant-admin01-...`) that was created before the Safety Cases API became available to your organization receives a 403 error. Create a new Console Admin API key while that API is available to your organization, then resend the request with it.

Check what you requested before applying that fix. A 403 on a flagged message read can have other causes and different messages, so the age of the key is not necessarily the explanation there.